**Per-developer Claude Code spend for a Claude Console org: group by key or by actor?**

Group by `actor`. In the beta Usage and Cost Analytics API, a member who signs in to Claude Code with their Claude Console account is the `actor`, the identity the requests are attributed to, whichever way they sign in.

The `api_key_id` dimension is less dependable here because it depends on the sign-in path. If Claude Code creates an API key at sign-in, `api_key_id` holds that key's ID, and the key lives in the Claude Code workspace. After a sign-in without an API key, `api_key_id` is `null`. A report grouped only by key would put all of those keyless members' usage under `null`.